Courier is a distributed queuing system that Datadog introduced in 2024. Building it took one year, done completely by hand and from scratch. Datadog's VP of engineering, Sesh Nalla, said of the project: "The difficulty was not building the parts; it was making the interactions between them observable, testable, and verifiable." The team therefore applied formal modeling and simulation, and it raised the rigor in the parts where mistakes would be expensive or hard to reverse.